**Q: I assumed the Claude add-in in Excel and the one in PowerPoint were totally separate chats. So I have to re-explain everything whenever I switch apps, right?**

No re-explaining is needed. With Claude for Microsoft 365, a single conversation can carry its context across Word, Excel, PowerPoint and Outlook. You might build an analysis with Claude in Excel and then hand it to PowerPoint to make the slide. A memo written in Word can likewise serve as the source for a draft reply in Outlook. The context of the document you are working on travels into the next one you build, which is the main difference from working with Claude in just one app.